A plant manager at a bottling company lost most of a working day when one part of the old scheduling system broke and everything that depended on it stopped. He wants to understand why a single fault could halt so much, and what kind of design avoids it.

The weakness has a name: a single point of failure, meaning one component whose failure takes the rest down with it. Anthropic's Code Modernization Playbook says that single points of failure plague legacy systems, where one component failure could bring down entire business operations for hours or days.

The playbook's answer is high-availability architecture, which it says eliminates these single points of failure. It presents this as part of risk reduction, one of the four returns of code modernization alongside speed and scale of development, knowledge preservation and financial gains.